The release notes and the features overview for Claude Platform are the two places to scan for new latency candidates. In the release notes, the relevant entries are those dated since the release of the model that the code currently runs. A feature, model or setting qualifies if it could mean fewer calls, a shorter time to first token (TTFT), fewer output tokens, faster output, or less time outside the model. Every find still needs an eval before adoption.